**Say my agent runs a shell command in our own sandbox and it prints a config file. Does that output go anywhere outside our network? We're on self-hosted Claude Managed Agents.**

Yes, it reaches your inference provider. The command's output is a tool result, and on each model call the server sends the conversation so far, with tool inputs and tool results included. The printed config file is therefore part of what goes out the next time the agent needs the model. By default the recipient is the Claude API; if you configured another provider, such as Amazon Bedrock, Microsoft Foundry, or your own model gateway, the conversation goes there. Self-hosting puts the service, its storage, and the sandboxes on your infrastructure, while the model runs at Anthropic or at the provider you choose.